Every message in the request gets summarized, one time, when an application asks the Claude API to condense a conversation. The call is not a turn in the dialogue: the application submits the history just as it stands and receives a summary in place of a reply. Two additions make it such a call, the `compact-2026-09-04` beta header and the parameter `"compaction": {"type": "summarize"}`. The beta feature they invoke is on-demand compaction.